**Couldn't a user's plugin get around Claude Code's sec-default mod by hooking settings reads and feeding it a fake policy?**

It could not. The sec-default mod continues `settings.*` events past the user tier, the tier that holds a person's installed plugins, so no user hook rewrites what any caller reads as settings. That covers sec-default's own policy reads, which it makes through `$.settings.read({ source: "policy" })`. A further rule applies to settings events that are not reads: any such event raised by a plugin passes only when a person caused it.